`chat_metrics` holds a user's claude.ai activity on each row of the Claude API's beta List User Activity endpoint (`GET /v1/organizations/analytics/users`), which needs a Claude Enterprise plan and a `read:analytics` key. The example response shows twelve fields: `message_count`, `thinking_message_count`, `distinct_conversation_count`, `connectors_used_count`, `distinct_connectors_used_count`, `distinct_artifacts_created_count`, `distinct_files_uploaded_count`, `distinct_projects_created_count`, `distinct_projects_used_count`, `distinct_shared_artifacts_viewed_count`, `distinct_skills_used_count` and `shared_conversations_viewed_count`.